**Where model requests go when Claude Desktop is managed from the web**

Daniel, a cloud architect at a retailer, has Claude Desktop sending its model requests to Amazon Bedrock. His IT team proposes managing the app from Anthropic's web console, and he has two questions: would traffic move away from Bedrock, and how would the settings reach each employee's computer?

The traffic stays where it is. When Claude Desktop on third-party clouds is managed from the Enterprise Admin Console, which Anthropic announced in beta on September 8, 2026, model requests keep going to the organization's inference provider, the service that runs the model, on Amazon Bedrock, Google Cloud, or Microsoft Foundry.

As for delivery, each person's app gets its settings when that person signs in. The retailer's admins therefore don't need to push an MDM profile or run a bootstrap server, though both of those methods still work.